`anthropic-user-profile-id` is the request header that a platform fills in once a customer is onboarded to Enterprise Frontier Safeguards (EFS) on Claude Platform. Its value is the ID of that customer's user profile, and it belongs on every Claude API request made for the customer:

```
anthropic-user-profile-id: <the customer's user profile ID>
```

The request also has to travel through the workspace that fits it, such as the workspace with EFS on when the platform holds the customer's bucket. For its first customer, the platform verifies the setup before sending real requests.